A Code session started without choosing a folder works in a private folder that Claude Desktop on third-party (3P) makes for it. When automatic deletion removes the idle session, it also deletes that private folder with every file in it. The folder stays if another session still uses it. In version 19.28495.1 or later, the app keeps both the session and the folder while any file in the folder has changed within the retention period.